**New to Beckett, no account yet. How do I get going with the plugin?**

Open the Beckett plugin's Connectors tab and select Connect. After that, you either sign in or create an account. Having no account beforehand is not an obstacle, since creating one is offered as an option at that step; people who already have an account simply sign in. These are the starting steps given in Beckett's listing in the Claude marketplace, which describes the plugin as a place for self-organizing notes plus tasks, reminders, a calendar, grocery lists and similar personal information that Claude can find and update.